**We signed something with Anthropic's legal team, so I think we're cleared for health data on the Claude API. Anything else to flip on?**

First confirm that the signed document is the Business Associate Agreement (BAA), then check the second prerequisite: the organization itself must be HIPAA-enabled. A HIPAA-ready Claude API integration needs both. Eligible organizations can handle the two steps directly in the Claude Console, where they review and execute the BAA and enable HIPAA readiness. After that, you can process protected health information (PHI) through supported API features while supporting your organization's HIPAA compliance. One distinction matters: the Console is where you enable HIPAA readiness, but processing PHI through the Console interface is not covered.